**When a cloud session won't come down to your terminal**

Continuing a Claude Code cloud session in your terminal depends on how you are authenticated. An API key or a Console account isn't enough, because the feature needs a claude.ai subscription login. Running `claude auth login` in the shell and signing in with claude.ai fixes that case. If your claude.ai access comes through an organization, ask an Owner whether cloud sessions are enabled. The feature with this requirement is teleport, started with `claude --teleport`.